The `files-api-2025-04-14` beta header affects how the Claude Files API returns a file's expiry. Requests that send this header get the expiry value, read as `expiresAt()` in the Anthropic Java SDK, back only when an expiry is set. Java code that works with expiring files should use `client.files()` with no beta header, available in SDK 2.56.0 or later.

```java
FileMetadata temporary = client.files().upload(
    FileUploadParams.builder()
        .file(Paths.get("/path/to/doc.pdf"))
        .expiresInSeconds(86400L)
        .build());
System.out.println(temporary.expiresAt());
```